**Q: In the small-multiples pattern of the Data Analyst plugin's data-visualization skill, all the panels use the same axes, right? And how is the grid sized?**

Yes. Small multiples are a grid of little charts, one panel per category, and this skill from Anthropic's anthropics/knowledge-work-plugins repository creates the grid with `sharex=True, sharey=True`, so every panel shares its axes. The grid has at most three columns, and the row count is rounded up to fit all categories:

```python
categories = df['category'].unique()
n_cats = len(categories)
n_cols = min(3, n_cats)
n_rows = (n_cats + n_cols - 1) // n_cols

fig, axes = plt.subplots(n_rows, n_cols, figsize=(5*n_cols, 4*n_rows), sharex=True, sharey=True)
```

Seven categories, for example, give three columns, three rows and a `figsize` of 15 by 12. Two categories give two columns and one row.